**How does `fallback_has_prefill_claim` affect my retry if the turn used server tools?**

It can decide whether your token is usable. In the fallback credit beta on the Claude Messages API (`fallback-credit-2026-07-01`), when server tools have already run and that flag is `true`, the token works only on a retry that continues the partial response. Any retry that doesn't continue can run those tools again and bill them again.

To continue, append the refused `content` as one assistant message, omit tool calls that have no result, and trim trailing whitespace. In Python:

```python
def continuation(content: list[BetaContentBlock]) -> BetaMessageParam:
    blocks = [block for block in content if block.type != "tool_use"]
    if blocks and blocks[-1].type == "text":
        blocks[-1] = blocks[-1].model_copy(update={"text": blocks[-1].text.rstrip()})
    return {"role": "assistant", "content": blocks}

if details.fallback_has_prefill_claim:
    messages = [*messages, continuation(response.content)]
```

Here `response` is the refused message and `details` is its `stop_details`.